`before_id` and `project_ids[]` are List chats parameters in the Compliance API that work only in the user-filtered form, meaning a request that passes `user_ids[]`. The first paginates backward, and the second filters chats by project. An organization-wide query, which omits `user_ids[]` and includes every Claude Enterprise chat that the key covers, supports neither of them.